A Python script that writes product descriptions for an online shop reads its result from `content[0]`, the first content block of the Claude API response. One day it crashes because that block has no `text` field.

The response now includes thinking, Claude's reasoning before the answer. A response that includes thinking starts with a `thinking` block, so position zero no longer holds the answer. Code should pick blocks by their `type` and read the answer from the `text` blocks:

```python
def answer(content):
    # content: the response's content blocks, as dicts
    return "".join(b["text"] for b in content if b["type"] == "text")
```

This function skips the leading `thinking` block. It also works on responses that have no thinking block at all, which happens with adaptive thinking when Claude answers a request directly.